**Q: I'm generating a price list in Word with docx-js. How do I get a row of dots leading to a right-aligned number, and a divider line between sections?**

For the dots, Anthropic's docx skill says to put a `PositionalTab` inside a `TextRun`. The row of dots is called a dot leader, and these are the settings:

```js
alignment: PositionalTabAlignment.RIGHT
leader: PositionalTabLeader.DOT
```

`PositionalTab` is also the tool for any text that should be right-aligned on the same line as other text. Typing literal `.` characters or padding with spaces is what the skill warns against. The divider, a horizontal rule, should be a bottom border on a paragraph; don't use a table for it.